**What a marketing team can do in Slack before any tool is linked**

Suppose a campaign channel in Slack has no link to a docs tool, a CRM or a data warehouse. The team can still ask Claude to summarize what was decided that week, turn a thread into an announcement draft, or save tone and terminology rules for later drafts. These jobs run on Slack content alone, so no admin has to add anything first. In Claude Tag, recaps, drafts and brand voice rules are the marketing tasks whose required connection is none.